Every night, an accounting firm's Go service resends each stored secret for Claude's Slack integrations, changed or not. Its report of recent changes now lists every credential daily, and one credential's saved ID suddenly returns `404`.

Both effects come from how the Claude Tag API (beta, Claude Enterprise only) treats a credential held by a Bundle. Normally a request that alters nothing writes nothing. A request that sends a credential's secret is the exception and always moves `updated_at`, which is `UpdatedAt` in Go and C# and `updatedAt` in Java and PHP. To keep that timestamp meaningful, the service should send a secret only when it has a new one.

The `404` needn't mean that someone deleted the credential. A credential's ID, which starts with `apc_`, also returns `404` after a person replaces its secret in claude.ai, so the saved ID can't be assumed permanent.